**Worked example: planning Claude Cowork for a Team plan**

Dana leads operations at a company on the Team plan. She wants to know whether Claude Cowork, Anthropic's product for collaborating with Claude on tasks, suits her group. She writes down four requirements and checks each one.

**Requirement 1: It has to work with the company's plan.** Claude Cowork can be used on Team and Enterprise plans. Dana's Team plan qualifies, and the answer would be the same if the company were on Enterprise.

**Requirement 2: Some of the work involves a browser.** Browser use in Claude Cowork can be set up for Team and Enterprise plans. Dana lists this as its own setup item, next to the plan check.

**Requirement 3: One status summary is needed repeatedly.** Cowork lets users schedule recurring tasks, so Dana marks the summary as a candidate for scheduling.

**Requirement 4: A colleague in IT wants to see how Cowork is used.** Claude Cowork activity can be monitored with OpenTelemetry. Dana passes that name along as the monitoring route to investigate.

Her finished note reads:

- Plan: Team, on which Cowork can be used.
- Browser use: to be set up for the Team plan.
- Status summary: to be scheduled as a recurring task.
- Monitoring of Cowork activity: OpenTelemetry.

Each of the four requirements maps to a capability of Claude Cowork.